**`error_max_structured_output_retries`**

In `scheduled_review.py`, the Claude Cookbook's scheduled repository reviewer on the Python Claude Agent SDK, this subtype appears on a failure line with exit code 1:

```
REVIEW-RUN-INCOMPLETE ... subtype=error_max_structured_output_retries
```

It has two possible causes. Either the reply repeatedly failed validation against the output schema, or a model fallback retracted a completed reply with no retry left to replace it. Neither is a session problem, so the script keeps its session file, `.last_review_session`. The line should raise an alert.